**Our existing script posts to `/oauth2/v1/token` on Okta and gets a JWT back. Can I reuse that endpoint for Workload Identity Federation with the Claude API?**

No. A token path of `/oauth2/v1/token`, with no authorization server ID in it, belongs to the Okta org authorization server. Okta does not publish signing keys for tokens issued directly by that server, so an external party such as Anthropic cannot validate them.

Workload Identity Federation with Okta needs a custom authorization server. You don't necessarily have to create one, since the built-in `default` server counts as custom. Point the script at the `/v1/token` endpoint under that server's issuer URL, which looks like `https://<your-domain>.okta.com/oauth2/<auth-server-id>` or ends in `/oauth2/default`.